**Q: Working through "Claude with Amazon Bedrock" on Claude Academy. Where does the project reshape MCP tools for Bedrock, or do I have to write that myself?**

The course project already includes it. The function `to_bedrock_tools`, in `core/bedrock.py`, translates Model Context Protocol (MCP) tool definitions into the format that Claude on Amazon Bedrock understands, and the project handles this conversion automatically.

The function exists because the MCP spec uses its own format for tool schemas, which is slightly different from what Bedrock requires. The definitions that your MCP client gets from the server don't exactly match what Claude expects, and `to_bedrock_tools` closes that gap.